**Is there a cap on how many values one filter accepts in Claude's Usage and Cost Analytics API, and how do several filters interact?**

Each filter in this beta API takes up to 100 values. In a query string, write the filter in bracket notation and repeat it once per value. Values of the same filter combine with OR, while different filters combine with AND:

```text
models[]=claude-opus-5-6&models[]=claude-sonnet-5&api_key_ids[]=apikey_01Rj2N8SVvo6BePZj99NhmiT
```

In a Claude Console organization, that query matches requests that this key authenticated and that used either `claude-opus-5-6` or `claude-sonnet-5`. No `group_by[]` is needed, because filters work with or without grouping. Most dimensions you can group by have a matching list filter, though not all of them do.